# How to build a menu bar timer and install it as a Mac app with Claude Desktop

These steps use Install as app, a beta feature that turns an artifact (something Claude makes for you) into a desktop app with its own window and icon. On a Mac it requires Claude for Mac version 6.28899.0 or later.

**1. Describe the app in a chat.** A request such as "Make a Pomodoro timer that lives in my menu bar" is enough to start.

**2. Install the artifact.**

1. Open the artifact in the main Claude Desktop window.
2. Open its title menu, or right-click the artifact.
3. Select "Install as app." If it isn't visible, look under Details.
4. Select "Install" to confirm.

The same option appears under Share, and an artifact can build its own install button if you ask for one. Whichever path you take, Claude asks you to confirm.

**3. Open the app.** On macOS it is in the Claude Apps folder inside the Applications folder in your home folder, and it also shows up in Spotlight and the Apps launcher. Inside Claude Desktop, select "Open installed app" on the artifact, or go to File > Apps, select the app, and select "Open." To keep it in the Dock, right-click its icon and select Options > Keep in Dock.

**4. Answer the permission request.** The timer has to ask before it shows a menu bar item. Select "Allow" to let it.

**5. Stop it when you're done.** An app with a menu bar item keeps running after its window is closed. Quit it from the Dock, or press Cmd+Q while it's the active app. The Windows counterpart is an app with a system tray icon, which stops when you select "Exit" in the tray icon's menu.